Buried in a property management firm's shared request builder is the line `speed: "fast"`. Nobody remembers adding it, and the tenant notices drafted by Claude Opus 4.6 never seemed to arrive sooner. The firm is about to adopt Claude Opus 5.6.

The line asks for fast mode. It could sit unnoticed because Claude Opus 4.6 can accept `speed: "fast"` and run at standard speed anyway. Claude Opus 5.6 handles the same request in one of two ways. Where it has fast mode, such as Claude Models on Google Cloud (Anthropic managed or Google managed), the request is billed at premium prices. Where fast mode isn't available, the request returns an error.

Since tenant notices are not urgent, the firm stays at standard speed: it removes `speed` from its Messages API requests, along with the `fast-mode-2026-02-01` beta header if the builder sends it.